An engineering lead at a company that makes creative software must pick an AI model for a feature that turns layouts into code. She wonders what criteria a design-focused company would use, since correct code alone would not satisfy her designers.

Figma faced a similar choice. According to Anthropic's case study on Figma, when the company evaluated AI models it sought one that could generate high-quality code while also understanding design intent and aesthetics. Alex Mullans, a product manager at Figma, described the process: "We regularly evaluate various models. Claude consistently delivers the right combination of speed, accuracy, and understanding user intent." The evaluation is recurring, and the verdict on Claude is Mullans's own. Figma uses Claude to power Figma Make, its product for creating interactive prototypes or apps.